Every notice from a library's reminder tool must open with "Dear reader,". The developer asks for that in the prompt and patches the replies that ignore it.

On Claude models that accept it, a prefill sets how a response starts, such as a fixed format or no preamble. A prefill is developer-written text in an `assistant` message placed last in the Messages API `messages` array. A developer-written `assistant` message anywhere else is allowed but isn't a prefill.

```json
[
  {"role": "user", "content": "Write a short overdue book notice."},
  {"role": "assistant", "content": "Dear reader,"}
]
```

Claude continues that text, and the response holds only the continuation. The code joins the prefill and the response's `text` value to build the full notice.

Only Claude 4.5 and earlier models accept a prefill, unless retired on the platform in use. All other models return a 400 error.